**Spotting a changing request prefix in Claude Code**

When Claude Code keeps writing large numbers of tokens to the prompt cache on every turn, the request prefix is not holding still. The prefix is the beginning of each request, and a change anywhere in it forces everything after that point to be recomputed. The symptom is a `cache_creation_input_tokens` value that never settles down. A healthy session looks the opposite way: `cache_read_input_tokens` is large relative to the creation count, which is called a high read-to-creation ratio.